**Daily totals versus per-person activity**

Two requests landed on Kwame's desk at a consulting firm. The managing partner wants a day-by-day picture of overall activity in the firm's Anthropic organization, and the training lead wants to see activity person by person to plan coaching sessions.

The Anthropic TypeScript SDK has a separate analytics method for each. `client.organization.analytics.summaries.list({ ...params })` calls GET /v1/organizations/analytics/summaries and returns `AnalyticsSingleDayActivitySummariesPageCursor`, a page of single-day activity summaries, which suits the partner's chart. `client.organization.analytics.users.list({ ...params })` calls GET /v1/organizations/analytics/users and returns `AnalyticsUserActivitiesPageCursor`, a page of user activities, which suits the training lead. Each method takes only a params object.

```ts
// client is the Anthropic SDK client
const daily = await client.organization.analytics.summaries.list({ ...summaryParams });
const perUser = await client.organization.analytics.users.list({ ...userParams });
```